Event types, one of the fields on a Claude Managed Agents webhook endpoint, controls which notifications Anthropic delivers there. Subscription works per `data.type`, the payload value naming the kind of event, for example `session.status_idled` or `vault_credential.refresh_failed`. An endpoint receives only the types it is subscribed to, so one subscribed solely to `session.status_idled` gets no vault credential events.